**The response schema for service account memberships shows `"workspace_billing"` as a possible role, so I can make my service account a billing member of a workspace, correct?**

That isn't possible. In the Claude API, service accounts cannot hold the `workspace_billing` role. The mix-up is understandable: the `ServiceAccountWorkspaceMember` object, which describes a service account's membership in a workspace, types its `workspace_role` field as `WorkspaceRole`, and that type lists five values including `"workspace_billing"`. The request side is narrower. When you call `POST /v1/organizations/service_accounts/{service_account_id}/workspaces`, the `workspace_role` body parameter is a `NoBillingWorkspaceRole`, which allows only `"workspace_admin"`, `"workspace_developer"`, `"workspace_restricted_developer"` and `"workspace_user"`.